Every time Marco, a postdoc, opens a chat, he retypes the same paragraph about his project. On Fridays he skims journal listings by hand, and whenever a new model is announced he wonders whether it would do his work any better. He wants training that leaves him with working tools.

AI Fluency for Scientists (beta), on Claude Academy, has learners build three things that line up with his complaints. The first is a workspace where Claude already knows the learner's research, which ends the repeated explaining. The second is an agent that finds the new papers in the learner's field and reports on them every week. The third is a benchmark of five tasks that shows whether a new model is better at the learner's own work.